**Where do startup warnings go in an interactive Claude Code session? I suspect a typo in one of my permission rules.**

Check two places, in order. First look at the rows below the startup banner, where some warnings about permission rules appear, for example:

```text
⚠ Deny rule Bsh matches no tool · check for typos
```

Then check the debug log. Claude Code keeps that log only in debug mode, so start it from your shell with a path for the file, and open the file there:

```bash
claude --debug-file <path>
```

On versions before v2.1.305, look on stderr as well, including for the permission-rule warnings that now show as rows below the banner.